**Viewing a plugin's installation settings from TypeScript**

Checking which installation settings exist for an organization plugin starts from that plugin's ID. The ID fills the `{plugin_id}` segment of GET /v1/organizations/plugins/{plugin_id}/installation_settings, and the result is a `PluginInstallationSettingsPageCursor`. The URL spells the resource in snake case, while the Anthropic TypeScript SDK spells it in camel case as `installationSettings`, so the method to use is `client.organization.plugins.installationSettings.list`.

```ts
const installSettings = await client.organization.plugins.installationSettings.list(
  pluginID,
  { ...params },
);
```